**MCP transports and the message patterns they carry**

A transport in the Model Context Protocol (MCP), specification revision 2026-07-28, determines how JSON-RPC messages are framed and delivered between client and server. That is the only respect in which one transport differs from another. Every transport carries all of the core message patterns: Request and Response, Multi Round-Trip Requests, and Subscribe and Notify.